# How to turn on proxy-only egress for the Claude apps gateway

Proxy-only egress makes the Claude apps gateway hand hostnames to your forward proxy without resolving them. It requires v2.1.277 or later.

**1. Harden the proxy first.** Once the mode is active, the gateway does not inspect the address a proxied hostname resolves to, so the proxy's allowlist must be at least as strict as the gateway's own check. Configure the proxy to reject each of these both by name and by resolved address:

- cloud metadata endpoints, such as `169.254.169.254` and `metadata.google.internal`
- link-local addresses
- the proxy host's own loopback
- the unspecified address, `0.0.0.0`

**2. Set the environment.** The switch is an environment variable and not a `gateway.yaml` option, which keeps the file from relaxing the address check.

```bash
export HTTPS_PROXY=http://proxy.corp.example.com:3128
export NO_PROXY=
export no_proxy=
export CLAUDE_GATEWAY_PROXY_IS_EGRESS_BOUNDARY=1
```

**3. Check the preconditions.** The last line has no effect unless three things are true. A proxy is named in `HTTPS_PROXY` or `HTTP_PROXY`. `NO_PROXY` and `no_proxy` are both empty, which means overriding them with empty values on the gateway container when the platform injects either into pods. `CLAUDE_GATEWAY_ALLOW_LOOPBACK` is not turned on.

**4. Start the gateway and read the boot log.** At the default log level, an active setup prints:

```text
network: proxy <host> is the egress boundary
```

When a precondition fails, you get a warning that names the variable at fault, and the gateway carries on with its default behavior.